An app that treats any plugin load error at start-up as a failure can trip too early on version 0.3.323 or later of the Claude Agent SDK for TypeScript, while the background install is still running. Setting the following variable waits for it:

```bash
CLAUDE_CODE_SYNC_PLUGIN_INSTALL=1
```

The risk came with a change in that release, which added load errors of plugins enabled by managed settings to the list in `init.plugin_errors`.